Two engineers on a property-search agent tried opposite fixes for runaway tasks. One killed any task that ran too long, and users got blank results. The other removed the kill and showed Claude a running clock, and tasks still hung whenever a call froze.

Each had used half of the approach. On the Claude API, a stop is a limit enforced outside the model, by code or the API, and a signal is a count the model sees but nothing enforces. A stop alone ends the task with no answer. A signal alone doesn't hold when a call stalls.

The two work best together, paired by what they count: a task timeout with elapsed time shown, a call cap with a last-call message, or `max_tokens` with a task budget. For this agent, the clock prompts an answer and the timeout catches frozen calls.